Precision or certainty is the choice when a script should stop in a Claude Managed Agents session with async tools (beta, header `managed-agents-2026-04-01`). The precise route asks the agent, which can list the primary thread's open scripts and end just one; the server follows by closing the open calls of that script. The agent might not act on the request, though. The asking is done with a `user.message`, while a script that has to end calls for a `user.interrupt` event.